Open Organization settings in claude.ai, go to the tags page at claude.ai/admin-settings/tags, and read the tag's name. Write it in lowercase and swap each space for an underscore, so that Cost code turns into `cost_code`. The result is the tag key that a Claude Enterprise organization uses for beta project tag reports in the Usage and Cost Analytics API. The key alone isn't sufficient: access to project tags is required too, and the tag has to be set on projects through claude.ai or the Admin API.